**I assumed thinking grows in even steps as you raise Claude's effort. Is that roughly what happens?**

The steps were far from even in Anthropic's example. Effort is the Claude API setting for how many tokens a response gets, and Anthropic sent a single prompt at each level over three runs on Claude Opus 5.5. Thinking tokens came out as follows:

| Effort level | Thinking tokens |
| --- | --- |
| `low` | 14–16 |
| `medium` | 77–97 |
| `high` | 19–116 |
| `xhigh` | 234–275 |
| `max` | 2,958–6,427 |

The `high` range extends both below and above the `medium` range, and the jump from `xhigh` to `max` dwarfs the rest. A different prompt or model will give different figures.